Create Invite (`POST /v1/organizations/invites`, a beta organization endpoint of the Claude API) picks a seat automatically on plans that draw members from a finite pool of purchased seats. The invite consumes a seat from the lowest tier that has availability. Callers cannot choose the tier, because the endpoint has no seat-tier parameter. If no seat is free, the request fails with a 400 error, and no seat is purchased.